**Q: In the On-Call Kit's correlation table, I take it a row tagged "unverified" is only a guess to be tested. Have I got that right?**

Yes. The `test-failures.md` reference in Anthropic's On-Call Kit says that rows marked unverified "are hypotheses, not conclusions". The correlation table holds mined "if you see X and Y, it means Z" rows under four columns: If you see, And, It usually means, and Then. Every row carries provenance, meaning how many times the pattern was seen and in which incidents. One example row ends with "seen 2×: INC-107, INC-124", while the unverified row ends with "seen 1×, unverified: INC-129". Those incident IDs and counts are fictional example content.